**`publish.yml`: the QuickDesign CLI release workflow**

`.github/workflows/publish.yml` is the GitHub Actions workflow that automates QuickDesign CLI releases. A tag push to `main` triggers `npm publish`. Before publishing, the workflow verifies that the git tag matches `package.json#version` and fails loudly on a mismatch, for example a `v0.1.2` tag with `package.json` at `0.1.1`. A release and a dry run look like this:

```bash
npm version patch        # or: minor / major
git push --follow-tags

gh workflow run publish.yml -f dry_run=true
```